A backend developer at a logistics company has a working Python connection to an MCP (Model Context Protocol) server. He has the address of a document as a plain string, and he wants one method that takes the string and gets the document back.

That address is a resource URI, and a resource is data the server exposes for direct use in prompts. His client class needs a `read_resource` function that calls `read_resource` on the MCP session:

```python
from pydantic import AnyUrl

async def read_resource(self, uri: str) -> Any:
    result = await self.session().read_resource(AnyUrl(uri))
    resource = result.contents[0]
```

Three details matter. The URI string is wrapped in `AnyUrl`. The call is awaited inside an `async` function. The resource itself is the first item of `result.contents`. After these lines, the function checks `resource.mimeType` and returns the content parsed accordingly.